# Decision guide: what a chat interface does with each Claude Messages API block

The `content` of a `Message` from the Claude Messages API is an array of blocks that the model generated, and the `type` of each block decides its shape. Types include `text`, `thinking`, `redacted_thinking`, `tool_use`, `server_tool_use`, `web_search_tool_result` and `web_fetch_tool_result`, so an interface should check `type` before reading any other field.

**If the block is `text`,** display its `text` string, as in `{"type": "text", "text": "Hi, I'm Claude."}`. Then check `citations`, which may be null. The citation type follows the cited document: `page_location` for a PDF, `char_location` for plain text, and `content_block_location` for a content document.

**If the request ended with an `assistant` turn (prefill),** treat the response as a continuation. After `{"role": "assistant", "content": "The best answer is ("}`, the response might be `[{"type": "text", "text": "B)"}]`, so the complete sentence is the prefilled text followed by the returned text. Confirm first that the chosen model supports prefill, because models without that support return a 400 error for such a request.

**If the block is `redacted_thinking`,** there is nothing to show. It appears when parts of the model's thinking were safety-redacted, and its `data` is opaque and encrypted. Keep the block anyway, and send it back unchanged when the multi-turn conversation continues.

**If the block is `web_search_tool_result`,** inspect `content`, which sits beside `caller` and `tool_use_id`. An array means `web_search_result` items, and their `title`, `url` and nullable `page_age` can fill a list of links; each item also has `encrypted_content`. An object of type `web_search_tool_result_error` means the search returned an error in place of results.